**Q: My Claude project now shows as RAG-enabled. That means worse, slower answers, right? Claude isn't holding all my files at once anymore.**

No, having RAG enabled does not reduce response quality. Accuracy remains consistent with in-context processing, the mode in which all project content is loaded at once.

Retrieval augmented generation (RAG) has Claude search your uploaded documents with a project knowledge search tool and pull only the most relevant information for your question. That retrieval is optimized, which keeps response times quick as you add more files. What changes is capacity, since a RAG-enabled project can store up to 10x more content. The feature comes with paid Claude plans (Pro, Max, Ultra, Team, and Enterprise) and activates automatically as project knowledge nears the context window limit.